Push-based and pull-based delivery describe how tickets reach a router that uses Claude to classify customer support requests. With push-based delivery, the ticketing system sends a webhook event to your routing service, which classifies the intent and routes the ticket. With pull-based delivery, your code goes and gets the latest tickets according to a given schedule, routing them at pull time. Both arrangements need the routing script wrapped in a service.